**Looping over participants in a Zoom Video SDK for Linux session**

To visit every participant, go from the SDK object to the session with `getSessionInfo()`, call `getAllUsers()`, and loop from zero up to `GetCount()`, fetching each entry with `GetItem(i)`. The list has type `IVideoSDKVector<IZoomVideoSDKUser*>*`. If only the current user is needed, `getSessionInfo()->getMyself()` returns it. Each entry is an `IZoomVideoSDKUser`, which the partner-built Zoom plugin's singleton-hierarchy guide (anthropics/knowledge-work-plugins) places at Level 3 of the SDK hierarchy.

```cpp
IVideoSDKVector<IZoomVideoSDKUser*>* users = video_sdk_obj->getSessionInfo()->getAllUsers();
for (int i = 0; i < users->GetCount(); i++) {
    IZoomVideoSDKUser* user = users->GetItem(i);
    bool isHost = user->isHost();
}
```